Suppose you want Claude to break a problem down, plan a solution and try out approaches before answering, with that reasoning placed in a section you can expand. Raising the effort level in the Claude app addresses a different matter, namely the thoroughness of each response. The two controls are independent and can be used in combination. The one that determines whether Claude reasons in an expandable section first is the thinking toggle.